**Q: We list some MCP servers under `managedMcpServers` in server-managed settings and a few more in a `managed-settings.json` file on each machine. I assumed Claude Code adds the two lists together, but users only get one set. Is that a bug?**

No, that is the default behavior. When an organization uses more than one admin settings source, Claude Code takes the `managedMcpServers` servers from only one of them, and it chooses that source by rank. The lists aren't combined automatically, so servers defined in the other source don't reach users. To provide the servers from every admin source, you have to merge the sources. The `managedMcpServers` key, which supplies remote MCP servers alongside the ones users add themselves, requires Claude Code v2.1.259 or later.